**Claude replied "Couldn't check this channel just now. Please try again in a moment." What was it checking?**

It was checking for guests. When your organization restricts Claude Tag in Slack channels that include guests, which is the default, Claude checks each channel for guest accounts before it replies. This message means that check failed briefly, so Claude chose to skip the reply rather than guess whether guests were present.

Mention `@Claude` again, since the check usually passes on a retry. If one channel keeps producing this message, report it to your Claude admin, the person who manages your organization's Claude account at claude.ai.